# Which key should read a Plugin's installation settings?

The Claude API endpoint `GET /v1/organizations/plugins/{plugin_id}/installation_settings` lists the settings that say which members an organization-owned Plugin is for. These questions lead to the right credential.

**Is the organization eligible?** The Plugins API is limited to Claude Enterprise. An organization on Claude Platform (Claude Console), or one with HIPAA readiness enabled, has no access to it.

**Which scopes are accepted?**

| Key | Scope | Condition |
|---|---|---|
| Admin API key | `read:plugins` | None |
| Admin API key | `read:org_audit` | None |
| Compliance Access Key | `read:compliance_org_data` | Only while the Compliance API is enabled |

**Do you need to read a child organization?** Choose a `read:org_audit` or `read:compliance_org_data` key that was created for all of a parent organization's linked organizations. Put the child's UUID or `org_`-prefixed ID in the `organization_id` query parameter, and the call reads that child instead of the organization the key was created in. Expect 400 for a value that is neither kind of ID, and 404 for an organization that is not a child of the key's parent or that lacks the Plugins API.

**Are you reading only your own organization?** Any accepted key serves. For keys other than the linked-organization kind, `organization_id` may name only the key's own organization, and any other yields 404. One exception to the parameter being optional: a key with no organization of its own must always supply it.

**Does the choice of key affect the rate limit?** The limit of 300 requests per minute applies to the organization the key was created in, or to the parent organization if the key has none. Every Plugins API `GET` and validation request shares it.